A classroom quiz builder has Claude return twenty questions as JSON that its front end renders directly. After a timeout, eleven questions and an unclosed bracket are sitting in the buffer, and the developer is tempted to ask for "the other nine" and splice the halves together.

That splice is the wrong move if the request uses structured outputs or strict tools on the Claude Messages API. Interrupted streams can usually be rescued by saving the partial response and sending a continuation request, but these two features are the exception. When such a stream breaks, do not continue from what arrived. Discard the partial output and send the request again.

In the quiz builder, the recovery code should check first whether the failed request used structured outputs or strict tools. If it did, clear the eleven questions and resubmit the original request.